**Host and read-only errors for credentials in the Claude API beta**

The beta surface of the Claude API describes each of its named errors with an HTTP status, an `error_code` string and a `details` object that repeats the code. Several of these errors concern credentials, which are held in a Bundle and have an `allowed_hosts` field.

Two codes reject a host, and they differ in scope. When a request includes a host that no credential may reach, the API answers with HTTP 400 and `credential_host_not_allowed`, whose details object is `BetaCredentialHostNotAllowedErrorDetails`. The second code, `credential_host_restricted`, comes from the organization's own network rules. It is also HTTP 400, and it appears when the organization has a rule that blocks requests to a host in the request or requires approval for them. Its details arrive as `BetaCredentialHostRestrictedErrorDetails`.

Read-only credentials account for two more codes. The code `credential_read_only` (HTTP 400) says that the credential is read-only: it is changed in claude.ai. The matching details type is `BetaCredentialReadOnlyErrorDetails`.

A read-only credential can also stand in the way of a different credential. If `allowed_hosts` covers a host that a read-only credential of the Bundle also covers, the result is `credential_host_in_use` with HTTP 409. Its details object, `BetaCredentialHostInUseErrorDetails`, carries one field more than the three above: a `credential_id` string that identifies the read-only credential and starts with `apc_`.